**So what does my morning brief actually show when there are sign-in code emails in Gmail? Are they just dropped?**

They are counted but not quoted. Under the Gmail inbox traps guide in Anthropic's Small Business plugin, a skill classifies emails with authentication material, such as one-time passwords or reset links, as handled and includes them in the count. It never quotes the subject or the snippet, never includes the body, and never follows or reproduces the link. If this mail has to be named at all, only the category appears. The guide's example line looks like this:

```
Handled (14) — 6 newsletters, 5 platform notices, 3 sign-in and security codes
```